Watching Claude fix a typo in a long configuration file, a backend developer notices that it searched the file for the line and then changed it, with no separate step to open the file. He recalls that an edit used to need that extra step.

Claude Code has a read-before-edit check, and version 2.1.160 widened what satisfies it. Single-file `grep`, `egrep` and `fgrep` commands now satisfy the check, so the Edit tool no longer requires a separate Read after a file has been viewed with `grep`. The condition is that the command is a single-file one. In his session, the `grep` on that one configuration file counted as the viewing step, and Edit could follow without a Read call in between.